An admin who wants to keep members off a particular model in Claude Code can switch that model off in the claude.ai admin console, as long as the organization is on a Claude Enterprise plan and members run Claude Code v2.1.187 or newer. Models are disabled one by one, and Haiku models always stay available. This console-based control is known as organization model restrictions, and it is separate from the `availableModels` list in settings.